**Are structured outputs limited to the Claude API?**

*A colleague told me schema-following JSON output only works if you call Anthropic directly, and that on the cloud providers it's still beta. We deploy through a cloud provider. Is he right?*

He isn't. Structured outputs, the feature that makes Claude's response follow a JSON schema sent with the request, are stable on all of these platforms:

- Claude API
- Amazon Bedrock
- Amazon Bedrock (bedrock-runtime)
- Claude Platform on AWS
- Claude Models on Google Cloud (Anthropic managed)
- Claude Models on Google Cloud (Google managed)
- Microsoft Foundry

That covers AWS, both Google Cloud arrangements and Microsoft Foundry in addition to the Claude API. The model you request must also be one that supports structured outputs, such as `claude-opus-5-6`.